A freelance event planner uses a venue booking site that asks for a username and password. On Tuesday she logs in so that Claude can fill in a booking form during a Cowork session, and she expects to come back on Thursday with a different task on the same site. Her question is whether she will have to sign in all over again in each new session. According to Anthropic's changelog, sign-ins in Cowork's built-in browser are shared across Cowork sessions, so the user logs in once. The built-in browser is the one that Cowork opens in its side panel when a task needs a website. Because Tuesday's sign-in was made there, it carries over to Thursday's session.